After a week of leave, Grace, a product manager, faces dozens of meetings to follow up on and long team channels to read. She wants Claude to help and asks which apps to link first.

In Claude Cowork, the links to outside apps are called connectors, and two kinds are among those most people set up first. Email and calendar, meaning Outlook via M365 or Gmail, let Claude pull context out of meetings, draft follow-ups and find past threads. Messaging, meaning Slack or Teams via M365, lets Claude search channel history and synthesize what the team has said.

Grace's company uses Gmail and Slack, so she connects those two. A colleague at a Microsoft shop would reach both Outlook and Teams through M365. Once they are on, she can ask for follow-up drafts and a digest of her team's discussion.